At a twelve-person agency, account director Fiona oversees paid social for a dozen clients and is tired of logging in and out of separate ad accounts to prepare reports. Adspirer Social Ads, a Claude marketplace agent for Meta Ads (Facebook and Instagram) and TikTok Ads, is built for agencies as well as in-house teams, according to its listing. It manages multiple brands and client ad accounts from one place. Fiona can switch between accounts in conversation, moving from one client to the next within the chat. She can also run PPC (pay-per-click) and paid media reporting across her whole book of accounts.